After a quiz, a fifth-grade teacher knows which students missed the question but not what to do with them during tomorrow's small groups.

The teacher notes produced under Anthropic's `k12-check-for-understanding` skill are meant to supply that next step. Claude is told to name which kind it is from the coherence map: a **prerequisite gap**, meaning prior-grade content is not yet secure, or an **on-grade confusion**, meaning the difficulty lies in this standard's own demand. Claude then makes the step concrete from the retrieved guidance by naming the specific sub-skill, representation or task type.

A prerequisite-gap row must route to a named prior standard code, never to "review earlier work." The same codes appear in the meta block's `Prerequisite standards` row, each with a short gist, so the teacher can see which earlier standard is involved.